**When is a name clash just a name clash?**

*After resending Create a plugin on the Claude Platform Plugins API I get `409 plugin_name_taken`. I know that sometimes means my lost request succeeded. When does it not?*

Handle it as an ordinary `plugin_name_taken` error in any of three situations. First, the response carries no `details.plugin_id`, so there is nothing to fetch. Second, the plugin it names is not yours, judged by `created_by` and, where needed, `release_notes`; if you cannot tell, count it as not yours. Third, the plugin's `created_at` is earlier than your first attempt, after allowing for a difference between your clock and the server's. In those cases, don't continue with that plugin as the result of your upload.